**Fewer prompts with a background check in Claude Code**

Claude Code can skip routine permission prompts while still vetting actions first. In this mode, a classifier working in the background looks at things like network requests and shell commands ahead of execution and checks whether they fit what you asked for. The mode is called `auto`. To make new sessions start in it, set `permissions.defaultMode` to `"auto"` in your user settings file, `~/.claude/settings.json`, because project and local files can't activate it.